**Q: Am I right that the product-legal plugin's setup interview saves my answers in a plain file I can open and edit myself?**

Yes. The cold-start-interview skill of the product-legal plugin, in Anthropic's claude-for-legal GitHub repository, writes a document titled "Product Counsel Practice Profile" to this path:

```
~/.claude/plugins/config/claude-for-legal/product-legal/CLAUDE.md
```

It is plain text, so you can read it and change it directly. The template has eleven headings, in this order: Who we are, Who's using this, Available integrations, Outputs, Launch review process, Review framework, Risk calibration, Marketing claims, Escalation, Connected systems and Seed reviews. The last is a table of the past launch reviews the skill read, with each launch's name, date, call and key learning.